**Q: My team is tired of clicking approve while Claude works on tasks in Claude Desktop on 3P. Can an admin let it run without the prompts, and what are we risking?**

An administrator can set `skipApprovalsEnabled` to `true`. In Claude Desktop on 3P (third-party mode), this boolean, available since version 20.3155.0, allows the "Skip all approvals" mode. In that mode Claude uses tools, edits files and fetches web pages in tasks without asking. The key is off by default, and the mode can put organizational data at risk.

Some limits remain. Blocked tools stay blocked, and tools that you set to `ask` still ask. Code sessions do not use this key at all. `disableBypassPermissionsMode`, or a ban on bypass mode in Claude Code's managed settings, turns the mode off.